**Close sessions first, then restore the missing entry**

Getting back a file, link, or empty folder that Claude Code removed at the end of a sandboxed shell command starts with shutting down every Claude Code session in the folder where it lived. Only after that do you make the entry again. This procedure applies when Bash sandboxing, which confines Claude's shell commands, is on and the deleted item was a new entry named `HEAD`, `objects`, or `refs`. It also covers a new `.git` file and a new, empty `.git` folder.